A greenhouse automation startup gives its agent functions for reading sensors and opening vents, all executed by the startup's own service. The first version runs every request the moment it arrives, and the developer wonders how to tell which ones are actually cleared to run.

In Claude Managed Agents (beta), the answer arrives with the call. Each call to a custom tool, one the client executes, appears as an `agent.custom_tool_use` event carrying the tool's `name`, its `input` and an `evaluated_permission` of `allow`, `ask` or `deny`. The event loop branches on that last field. In TypeScript:

```typescript
if (event.type === "agent.custom_tool_use") {
  switch (event.evaluated_permission) {
    case "allow":
      // run event.name with event.input, send user.custom_tool_result
      break;
    case "ask":
      // send user.tool_confirmation; run and send the result only if approved
      break;
  }
  // deny: do nothing, the server answers the call
}
```

Permission policies on custom tools first appear in `@anthropic-ai/sdk` 1.19.0.